**Q: What `max_tokens` should I budget when compaction is on and I run Claude Opus 5.6 at `max` effort?**

At least 64,000. That figure applies at both `xhigh` and `max` effort. At other effort levels, set the limit to at least 16,000 on any Messages API request that can compact.

The reason is that compaction, a beta feature, has the model write a summary, and Claude Opus 5.6 writes long ones. With a low limit, the summary can end up cut off or missing altogether. The field is `max_tokens` in the JSON request, `maxTokens` in the Java and PHP SDKs, and `MaxTokens` in the C# and Go SDKs. Review any small limit carried over from your previous model's configuration.